Two rows in a price-alert service's list of sites look like duplicates, yet the deduplication script insists they differ. One reads `amazon.com`; the other, `аmazon.com`, begins with a Cyrillic `а`.

They are different domains. This is a homograph attack, in which Unicode characters imitate familiar letters, and it can get past the domain filters on Claude's web search and web fetch tools. Names placed in `allowed_domains` or `blocked_domains` should be ASCII-only, and entries already in use should be audited for non-ASCII characters. A short Python check handles both before the Claude API request is built:

```python
domains = ["example.com", "docs.python.org"]
suspect = [d for d in domains if not d.isascii()]
if suspect:
    raise ValueError(f"Non-ASCII domains: {suspect}")

tool = {"type": "web_search_20250305", "name": "web_search", "allowed_domains": domains}
```

Running the same check once over the stored list exposes the look-alike row so it can be removed.